**Self-check: true or false on Claude Managed Agents dreams**

Dreams are a research preview feature in which Claude turns a memory store and past session transcripts into a new, reorganized memory store. Decide on each statement before reading its answer.

**1. Only Opus models can run a dream.**
False. Support spans four families: Claude Fable 5.2, 5.1 and 5; Claude Opus 5.6, 5.5, 5, 4.8 and 4.7; Claude Sonnet 5.6, 5.5, 5 and 4.6; and Claude Haiku 5.5.

**2. The feature lists two required beta headers.**
True. They are `dreaming-2026-04-21` and `managed-agents-2026-04-01`. A beta header is what gives a request access to experimental features and new model capabilities that are not yet in the standard API.

**3. Dreams lack HIPAA eligibility, but other parts of Managed Agents have it.**
False. No Managed Agents sub-feature is HIPAA eligible, dreams included.

**4. Ineligibility for zero data retention (ZDR) has an exception.**
True. Dreams are outside ZDR, apart from self-hosted Managed Agents under Legacy ZDR.

**5. A session's transcript disappears once the session is no longer in use.**
False. Sessions keep state, and a transcript remains stored until you delete it.

**6. The HIPAA and ZDR status is tied to `/v1/sessions` alone.**
False. The applicable endpoints are `/v1/sessions`, `/v1/agents` and `/v1/environments`.